# Decision Guide: Rankings, Ratings, Testimonials and Credentials

This guide follows the SEC compliance checklist in the compliance skill of Anthropic's Claude for Financial Advisors plugin, which reflects the rules as of July 2026.

**Does the content say "best," "top," "#1" or "leading"?** Without substantiation and a source, the word is flagged for rework. Superlatives about past picks are likewise flagged if they lack fair-and-balanced context.

**Does it mention SEC status?** "Approved/vetted by the SEC" is a red flag, and so is presenting "RIA" (registered investment adviser) as a credential that implies endorsement. The general advisory template names the firm as an SEC-registered investment adviser and adds, "Registration does not imply a certain level of skill or training." It is one of five templates, along with performance, forward-looking, testimonial and third-party rating, all meant to be adapted to the firm's approved language.

**Does it cite a third-party rating?** The template gives the rating, the date awarded, the period, the provider, and whether compensation was paid to receive or promote it.

**Does it quote a testimonial?** The template says whether the speaker is a current client or non-client, whether compensation was provided, and what material conflicts exist.

**What must be filed afterward?** Under Rule 204-2, the books and records rule, the checklist calls for keeping substantiation backup for material factual claims, the surveys or questionnaires behind ratings, and written promoter agreements. Every advertisement is kept too, as are communications about advice given or about the receipt or disbursement of funds or securities. The period is 5 years from the end of the fiscal year of last use or dissemination, in an easily accessible place, with the first 2 years in an appropriate office of the adviser.